**`client.beta.vaults.credentials.update` (Ruby SDK, Claude Managed Agents)**

`client.beta.vaults.credentials.update` rotates a credential stored in a vault, the Managed Agents container for MCP server credentials. A typical moment to call it is after a token refresh. The argument layout differs from `credentials.create`: the positional argument is the credential ID, while the vault ID travels as the keyword `vault_id:`.

```ruby
client.beta.vaults.credentials.update(
  credential.id,
  vault_id: vault.id,
  auth: {
    type: "mcp_oauth",
    access_token: "xoxp-new-...",
    expires_at: "2026-05-15T00:00:00Z",
    refresh: {refresh_token: "xoxe-1-new-..."}
  }
)
```